The Default Workspace can't receive a customer-managed encryption key (CMEK) on Claude Platform on AWS. The key goes on some other workspace, and that workspace must have no key attached yet. A new workspace is the ideal choice, though it isn't mandatory. The reason for preferring a new one is that data which already exists stays under Anthropic's key.